**Streaming a response in the Claude Java SDK**

A streamed response from the Claude API arrives as a sequence of events instead of one finished object. In the Java SDK, the entry point is `client.messages().createStreaming(params)`. It accepts a `MessageCreateParams` and returns a `StreamResponse<RawMessageStreamEvent>`, which is opened in a try-with-resources block and read through `streamResponse.stream()`.

The program below asks `claude-opus-5-6` for a haiku, prints the text as it comes in, and also ends up with a complete `Message`. The variable `client` is the SDK client.

```java
import com.anthropic.core.http.StreamResponse;
import com.anthropic.helpers.MessageAccumulator;
import com.anthropic.models.messages.Message;
import com.anthropic.models.messages.RawMessageStreamEvent;

MessageCreateParams params = MessageCreateParams.builder()
    .model("claude-opus-5-6")
    .maxTokens(64000L)
    .addUserMessage("Write a haiku")
    .build();

MessageAccumulator accumulator = MessageAccumulator.create();
try (StreamResponse<RawMessageStreamEvent> streamResponse = client.messages().createStreaming(params)) {
    streamResponse.stream()
        .peek(accumulator::accumulate)
        .flatMap(event -> event.contentBlockDelta().stream())
        .flatMap(deltaEvent -> deltaEvent.delta().text().stream())
        .forEach(textDelta -> System.out.print(textDelta.text()));
}
Message message = accumulator.message();
```

The four imports come from three packages: `StreamResponse` lives in `com.anthropic.core.http`, `MessageAccumulator` in `com.anthropic.helpers`, and both `Message` and `RawMessageStreamEvent` in `com.anthropic.models.messages`.

A delta is a small increment of content. The first `flatMap` keeps only content block delta events, the second keeps only those that carry text, and `forEach` prints each piece. Because `.peek(accumulator::accumulate)` sits ahead of both filters, the accumulator receives every event, including those the filters discard. A single pass therefore serves both the live output and the final message, which is read with `accumulator.message()` after the stream has been consumed.